**Getting a `BetaManagedAgentsCredentialValidation` for a vault credential**

The MCP OAuth validation of a credential held in a vault is requested with a POST to /v1/vaults/{vault_id}/credentials/{credential_id}/mcp_oauth_validate. What comes back is a `BetaManagedAgentsCredentialValidation`, not the `BetaManagedAgentsCredential` type that retrieving a credential returns. The request identifies both the vault and the credential, and in Python the vault ID has to be supplied by name. The Anthropic Python SDK's beta method for it is `mcp_oauth_validate`, found on `client.beta.vaults.credentials` of the SDK client.

```python
result = client.beta.vaults.credentials.mcp_oauth_validate(credential_id, vault_id=vault_id)
```